**An MCP setting for IT and admins on Team, Enterprise and API accounts**

IT staff and admins on Team, Enterprise or API accounts have a way to hand every Claude Code user in their organization an identical group of Model Context Protocol (MCP) servers, of the HTTP or SSE kind. Those three account types, along with the "IT and admins" department, are what Anthropic's changelog names for the feature. It is delivered as a managed setting, and its name is `managedMcpServers`.